**What is a restricted runner pool, and why does it block my sync job?**

*Q: Our repo-driven job sends `null` for anything missing from the config file. One Slack channel keeps returning `400`, and someone mentioned its environment is a "restricted runner pool."*

That explains the error. A restricted runner pool is a Claude Tag environment that only some members may use, and an organization owner chooses it in claude.ai. The Claude Tag API (beta, Claude Enterprise organizations only) returns `400` for a request that clears a stored environment of this kind. Because one rejected setting stops the whole update, nothing else in that request is stored either. Have the job omit the environment for that channel, since an omitted setting keeps its value. Clearing a stored reply mode returns `400` too.